Finding out which workspaces a Claude API federation rule has takes a `GET` request to `/v1/organizations/federation_rules/{federation_rule_id}/workspaces`, the beta operation named List Federation Rule Workspaces. Sending `POST` to that address adds a workspace to the rule instead, and that operation is Add Federation Rule Workspace. The `org:admin`-scoped OAuth access token for either call comes from `ant auth login --scope org:admin` or a workload identity federation rule, and an Admin API key does not work.